Omar, a graduate student in bioinformatics, has heard that Claude Code can draw on guidance about laying out plugins. He asks a labmate what he has to say for that guidance to come into play.

The guidance is the plugin-structure skill from the plugin-dev toolkit in anthropics/claude-plugins-official. According to its README, Claude Code activates the skill when users:

- ask to "create a plugin" or "scaffold a plugin"
- need to "understand plugin structure"
- want to "organize plugin components"
- need to "set up plugin.json", the plugin manifest
- ask about `${CLAUDE_PLUGIN_ROOT}` usage, the variable for portable path references
- want to "add commands/agents/skills/hooks"
- need "configure auto-discovery" help
- ask about plugin architecture or best practices

Omar is starting from nothing, so asking to "scaffold a plugin" matches a listed trigger. Later, a question about plugin architecture would match another.